Before a high-stakes decision rests on something Claude has written, the critical details need validation. That holds even when the prompt already permits uncertainty, requires quotes or restricts Claude to provided documents. Some false or context-contradicting text can still appear, because techniques for reducing hallucinations cut them down significantly without removing them completely.